# Design note: assembling the user turn when tool output and user input arrive together

**Context.** A chat service calls the Claude Messages API with async tools. A slow export tool is first answered with a running result (`status: "running"`), and its final output goes out afterward as a late result, meaning a further `tool_result` block for the same call. Users keep typing and attaching images while the export runs.

**Problem.** Appending events in arrival order can put a user's text or image in front of the late result. The API refuses that order with a 400 `invalid_request_error` whose message includes `` `tool_result` blocks must come before other content ``.

**Decision.** The service sorts pending input by kind: late results first, everything else after them.

```json
{
  "role": "user",
  "content": [
    {
      "type": "tool_result",
      "tool_use_id": "<id of the export call>",
      "status": "completed",
      "content": "Export finished."
    },
    { "type": "text", "text": "Can you summarize the export?" }
  ]
}
```

The fragment shows one message only. The full request also keeps the call and its earlier results in `messages` and has the wait tool in `tools`, which a request with a running or late result needs.

**Repairing a turn that was built in the wrong order.** The service handles two layouts:

1. Text or an image precedes the late result inside one `user` message. The service shifts that message's `tool_result` blocks to the front.
2. The text or image is stored as a `user` message of its own, directly ahead of the late result. The service either relocates that content behind the results or discards it.

The second layout needs a repair because the API merges consecutive `user` messages, so the order check has to look at the preceding message as well.